A release manager discovers that a colleague edited the prompt of a live AI agent on a Friday afternoon with no review. Any other production change at her company would have gone through testing and approval.

Anthropic's forward deployed engineers (FDEs) treat such edits as production changes. They help an agent's owner bring the agent into the company's existing release process. Changes to prompts, tools, or the model are then reviewed, tested against the eval suite (the tests that score the agent), and rolled out in stages, as they would be for any other production system.

Her existing process may need adjusting to fit. In some cases, Anthropic's FDEs review a company's release processes and governance frameworks ahead of the build and recommend changes to adapt them for agent building.